"Confirm Event/State Handling" is step 4 of the Meeting SDK macOS 5-Minute Preflight Runbook, which ships in the partner-built Zoom plugin in anthropics/knowledge-work-plugins. It gives three instructions for a Zoom Meeting SDK macOS app. Meeting and session state changes should be correlated with participant identity and role. Reconnect and waiting-room transitions should be handled explicitly. Callback, promise and event handlers should be kept idempotent to avoid duplicate actions.